**Exemption was `active` last month and isn't now**

*Terse question:* End customer applied to Anthropic for zero data retention (ZDR), got approved, traffic moved. Today the `data_retention_exemption` status on their Claude API user profile isn't `active`. Bug? Action?

*Answer:* It may not be a bug, because approval isn't permanent and Anthropic can withdraw it. Move that end customer's requests from your workspace with ZDR back to your workspace with 30-day retention. You have to make that change yourself, since requests through the wrong workspace keep going through without an error. The profile response doesn't state a reason, so ask the end customer whether their application is in review, declined, or still approved. Keep checking every profile's status on a schedule.